**One green badge can hide a disabled EFS feature**

A dashboard that shows a single approved badge per customer can miss a partial change in Enterprise Frontier Safeguards (EFS) on Claude Platform. A feature such as `storage` may become `inactive` with no movement in the overall status. The coverage of the approval is spelled out feature by feature in the user profile's `programs.efs.features` field, so that is where each capability is confirmed. A value of `active` is no promise that all features are on when it comes from `programs.efs.status` (C# and Go: `Programs.Efs.Status`).